A backend developer does his heavy builds on a shared Linux server and would like Claude to work there as well as on his laptop. His administrator first wants to list every machine that would see prompts and files.

Their company runs Claude Desktop on third-party (3P), which routes inference through a provider the organization configures. The app sends prompts, responses, files, and tool outputs only to the configured inference endpoint and stores them only on the local machine. What happens to the content at the endpoint depends on the provider.

The feature the developer wants is SSH remote sessions, and enabling it adds a machine to the list. Claude Code runs those sessions on a remote host, which also receives that content, sends it to the endpoint, and stores it. The administrator's list therefore holds the laptop, the endpoint, and the build server.